**Q: I'm piecing together a dependency history for our app. When did prompt caching first appear in the Anthropic Python SDK, and was streaming support for it added later?**

Both arrived in one release. Version 0.34.0 of the Anthropic Python SDK, dated 2024-08-14, added prompt caching as a beta and added client streaming helpers for prompt caching alongside it. There was no gap between the feature and its streaming helpers. For your history, record 0.34.0 as the first version with prompt caching and note that it was labeled a beta in that release. Version 0.33.0 (2024-08-09) and earlier releases predate it.